**Preflight checklist for Claude CMEK on Azure Key Vault**

Setting up a customer-managed encryption key (CMEK) for Claude with Azure Key Vault has prerequisites in two places, Claude and Azure. Clear every line before anyone creates a key.

**In Claude**

- [ ] CMEK is turned on for the Anthropic organization.
- [ ] The Compliance API is on.
- [ ] Anthropic has approved the organization for Access Transparency.
- [ ] You hold the right role: Organization Admin on Claude Platform, or Owner or Primary Owner on Claude Enterprise.
- [ ] The Anthropic organization ID has reached whoever will create the key. Copy it from the Claude Console's Organization page at platform.claude.com/settings/organization, or in claude.ai from **Organization and access** under **Organization settings**. Pass along the UUID alone, with no `org_` prefix. It goes into the key's tag, `anthropic-org-<ORGANIZATION_UUID>=true`, in lowercase.

**In Azure**

- [ ] You can create keys in the key vault.
- [ ] You can assign RBAC roles on that vault.
- [ ] You can create service principals in the Entra tenant. Application Administrator, Cloud Application Administrator, or an equivalent custom role covers this.
- [ ] The vault has a diagnostic setting for the `AuditEvent` log category.

Each Azure permission matches a later step. Key creation rights produce the key, the Entra role creates the service principal for Anthropic's application, and RBAC assignment rights grant that service principal access to the key.

The diagnostic setting is the item that concerns logging instead of permissions. If it is missing, Anthropic's operations on your key leave no audit trail.